**Keeping critical details after Claude Code compacts a conversation**

Long Claude Code sessions can drop important details, because a full context window triggers compaction, which replaces the conversation with a summary to free space. To put critical context back afterward, have a shell command print it as plain text to stdout; Claude Code takes that output and adds it to Claude's context. The way to run such a command after each compaction is to register it as a hook on the `SessionStart` event and set the matcher to `compact`.